**How does Anthropic's BD team keep Claude's replies to prospects accurate? Did someone have to write out a giant FAQ by hand?**

The team relies on a sales knowledge base, which John Albert, a business development rep at Anthropic, calls a foundational piece of the inbound setup in his August 2026 article. It is a document holding the questions the sales inbox receives most often, paired with the team's best answers, and Claude reads it before drafting any reply. Albert had Claude help create it by pointing Claude to the relevant sources of information. In the team's setup, Claude also keeps checking the document continuously and flags anything that might be stale. Users can then validate those flags, so a person confirms whether the information is actually out of date.